An estimator working on a quote types the shop's labor rate straight into the conversation, expecting it to be used for this job. In Claude for Manufacturing, a rate typed to any skill other than onboarding is not used for that run and is not repeated back. Claude offers the step 10 update instead, step 10 being the onboarding step that records commercial rates.

Commercial rates are not handled as credentials in this plugin. Onboarding asks for them directly and stores them. When the estimator gives the rate at step 10, it appears once in the approval draft, where the plant can catch a typo, and nowhere else in the conversation. Both behaviors come from the rule titled "Never repeat what was typed" in the plugin's `shared/secret-config.md` file.